**Q: I put Secured Transactions down as a weak subject, but my state uses NextGen. Am I right that the law-student plugin will point that out rather than quietly drilling me on it?**

Yes. When a student's practice profile lists a weak subject that their exam does not test, the `bar-prep-questions` skill in Anthropic's claude-for-legal repository tells Claude to flag it. According to the skill, the NextGen Bar Exam doesn't test Secured Transactions as a standalone subject. Claude offers three options in that case: (a) skip it, (b) drill the UCC Article 9 concepts that may appear inside integrated NextGen questions, or (c) drill it anyway because the student is curious or auditing the area.